**Where does the `caching` setting go in the advisor block?**

*My agent consults its advisor several times per session and I'd like those calls cached. I can't find the option in Claude Managed Agents (beta). Python SDK.*

There isn't one to find, because advisor-side prompt caching is automatic. The `advisor` member of the `multiagent` block has exactly two fields, `type` and `model`, and no `caching`, `max_uses` or `max_tokens` field. This agent is fully configured:

```python
agent = client.beta.agents.create(
    name="Backend engineer",
    model="claude-sonnet-5-6",
    system="You implement backend features end to end.",
    multiagent={
        "type": "multiagent_20261001",
        "advisor": {"type": "enabled", "model": "claude-opus-5-6"},
        "subagents": {"type": "disabled"},
        "workflows": {"type": "disabled"},
    },
)
```

The two disabled entries are unrelated to caching. Subagents and workflows are on by default, and this agent does its work alone.